Trade dress appears in the `fto-triage` skill (ip-legal plugin, Anthropic's claude-for-legal repository) as a cross-flag. If a product's appearance is the risk, the skill notes that the same facts may be a §43(a) product-configuration claim and tells Claude to flag it as a parallel track. The skill lists two requirements for such a claim. Secondary meaning is cited to *Wal-Mart Stores, Inc. v. Samara Bros., Inc.*, 529 U.S. 205 (2000). Non-functionality is cited to *TrafFix Devices, Inc. v. Marketing Displays, Inc.*, 532 U.S. 23 (2001).